# Pull request comments: searches that show no results

The bug under discussion: a dining app sometimes displays a web search with an empty result list. The app uses Claude for Foundation Models, the beta Swift package for Apple's Foundation Models framework (OS 27 betas), with Claude Sonnet 5.

```swift
let model = ClaudeLanguageModel(name: .sonnet5, auth: auth,
                                serverTools: [.webSearch(maxUses: 5)])
let session = LanguageModelSession(model: model, tools: [FindRestaurantsTool()])

for case .response(let entry) in session.transcript {
  for segment in entry.segments {
    if let activity = entry.claudeServerToolActivity(for: segment) {
      if case .webSearch(let search) = activity.content { print("Searched for \(search.query)") }
    } else if case .text(let text) = segment {
      print(text.content)
    }
  }
}
```

**Setup: correct.** Two kinds of tool are in play. `FindRestaurantsTool` conforms to `Tool` and is client-side, so the framework runs it on the device when Claude asks for it. Web search is a server tool, like web fetch and code execution. Anthropic's infrastructure runs it within a single round trip, and it is configured on the model.

**Loop: correct for placement.** A `Transcript.Response` entry represents each server tool call as an empty text segment. `claudeServerToolActivity(for:)` turns such a segment into a `ClaudeServerToolActivity` and returns `nil` for all other segments, so the search label prints at the spot where the search occurred.

**Cause of the bug.** When Claude also calls a client-side tool in the same turn, the server tool's result can come in a later response. The per-segment method then hands back the call without an `outcome`.

**Requested change.** Read results from `session.transcript.claudeServerToolActivities`. It covers every server tool call in the conversation and is the only accessor that pairs such a call with its result. Each activity's `content` carries the `query` and, once received, the search results.